**Does it matter if I tell Claude who will see the chart? The numbers are the same either way.**

It matters for the labels. When you upload a CSV to the Claude app and ask for a chart, naming the audience shapes how much the chart's labels assume about the reader. A short phrase such as "for a committee" is enough. One researcher preparing survey data on study habits and GPA ended a request for a correlation matrix with: "Don't hold back on making this readable; I'm presenting this to a committee." The audience mention is one of two prompt lines that shape the result. The other, "flag anything that surprises you," asks Claude for a read alongside the chart.